Leaving the stream at every idle event is wrong for a Claude Managed Agents client in Go, because a session also goes idle while it waits for the client. In that state the client stays on the stream, and each paused tool call is answered where its own event appears. The test is `event.StopReason.Type != "requires_action"` on an `anthropic.BetaManagedAgentsSessionStatusIdleEvent`, shown here inside a stream loop labeled `tail`.

```go
switch event := event.AsAny().(type) {
case anthropic.BetaManagedAgentsSessionStatusIdleEvent:
    if event.StopReason.Type != "requires_action" {
        break tail
    }
}
```